The `root-cause-capa` skill in the Claude for Manufacturing plugin drafts an 8D, a corrective action report organised into eight disciplines. Normally the draft goes into the plant's or the customer's controlled template, captured during the `onboarding` skill. If the plant's 8D template is not available, the skill uses the standard eight-discipline structure and flags that the controlled template was not available.